The M&A Transaction Table is a template in the competitive-analysis skill of the Market Researcher agent plugin, in Anthropic's anthropics/financial-services repository. It has six columns: Acquirer, Target, Date, Deal Value, Multiple and Rationale. Dates take the form MMM YYYY, deal values take the form $X.XB, and Rationale gives the strategic logic of the deal. The template reads:

```
| Acquirer | Target | Date | Deal Value | Multiple | Rationale |
|---|---|---|---|---|---|
| Company A | Company B | MMM YYYY | $X.XB | X.Xx EV/Rev | [Strategic logic] |
```